Gabriel directs a catering company with weddings, corporate lunches and a festival contract running at once. He keeps learning about slipped preparations only when a date is nearly on him. What he wants is a way to see what is already late and what is about to be, without opening every plan himself.

His teams track jobs in monday.com, and the monday.com AI Connector, offered through the Claude marketplace, addresses this question. With the connector, agents can surface three things: overdue work, at-risk work and deadline risk. They can do so across monday.com boards, items, owners, projects and portfolios.

That range matters to Gabriel because his trouble is not confined to one job. Late work may sit on a single item, gather under one owner, or spread over a whole portfolio of projects, and the connector's listing names all of these levels.